**How Claude authenticates** is the part of Claude Tag's **Add a connector** dialog that appears after an admin selects **Amplitude**. It lists two routes. **Paste an API key**, which is selected to start, connects with an Amplitude project API key and a secret key. **Sign in to Amplitude as Claude** connects by signing in as an Amplitude user. After picking one, the admin clicks **Continue to Amplitude**, and the connect form for that route opens.